**Q: Shortest way to add a stored agent to a Claude Managed Agents roster? Object required?**

No object needed. An entry in `subagents.predefined_agents`, the list of agents that a coordinator can delegate to, may be just the agent's ID as a bare string, such as `"agent_abc123"`. That shorthand references the latest version of the stored agent. A Python `multiagent` value for the beta `multiagent_20261001` type can therefore look like this:

```python
multiagent={
    "type": "multiagent_20261001",
    "subagents": {"type": "enabled", "predefined_agents": ["agent_abc123"]},
}
```

If you hold the agent object from an earlier create call, `reviewer.id` is the same form. A bare string has no room for a version number, so switch to `{"type": "agent", "id": ..., "version": ...}` when you need a specific version. Both forms can share one roster.